**A feature is missing from the short list: is it unavailable on Agent Platform?**

Absence from the commonly cited list doesn't settle the question, because that list isn't exhaustive. The answer is on the documentation page of the feature itself, and the Features overview lists every feature. What is confirmed for Claude Models on Google Cloud (Google managed) includes the Messages API, tool use, prompt caching, thinking, citations and structured outputs. Fast mode is confirmed too, though only on supported models, and Resumable Messages is offered as a beta.